**`CLAUDE_CODE_MCP_ALLOWLIST_ENV` (Claude Code environment variable)**

`CLAUDE_CODE_MCP_ALLOWLIST_ENV` changes the environment that Claude Code hands to the stdio MCP servers it spawns. With the value `1`, each such server starts with only a safe baseline environment plus the `env` configured for that server. It no longer inherits your shell environment, which is what it would otherwise receive.

```bash
export CLAUDE_CODE_MCP_ALLOWLIST_ENV="1"
claude
```